**Anthropic-managed Claude on Google Cloud: which log type covers Skills API calls, and is it enough by itself?**

For Claude Models on Google Cloud (Anthropic managed), turn on Data Access logs in Cloud Audit Logs to audit requests to the Skills API, which manages Agent Skills and their versions. That log type is not always enough, because Data Access logs can miss actions taken in the Claude Console. To cover Console actions, turn on your organization's Compliance API and read its Activity Feed, which records the creation and deletion of Skills and Skill versions. The Activity Feed captures only what happens while the Compliance API is on, and earlier operations can't be recovered, so enable it before you rely on it.